After a week of pilot use, the developer of a pottery studio's kiln-scheduling agent wants a quick terminal printout of what the agent has saved: names, sizes and a short fingerprint for spotting changes.

The agent's notes are memories in a Claude Managed Agents memory store, which application code can list host-side. The feature is in public beta, and the SDK adds the `agent-memory-2026-07-22` header. This Python loop prints both kinds of entry that a listing can return:

```python
for m in client.beta.memory_stores.memories.list(store.id, path_prefix="/"):
    if m.type == "memory":
        print(f"{m.path}  ({m.content_size_bytes} bytes, sha={m.content_sha256[:8]})")
    else:  # "memory_prefix"
        print(f"{m.path}/")
```

Entries of type `"memory"` are files, shown with their size and the first eight characters of the hash. Entries of type `"memory_prefix"` are directory-like nodes with only a `path`. Size and hash are available without `view="full"`, which is needed only to include `content`.